While searching the MCP Apps SDK reference, Hana found two functions whose names look almost the same. She runs a trip planner that renders in Claude, and she wants Claude to add stops to the itinerary that a traveler has open. She can't tell which function does that.

The two functions run in different places and do different jobs:

- `registerAppTool` is called on the server. It registers the tool that opens the view, where a view is one rendered instance of the app's UI in Claude.
- `app.registerTool` is called in the view. It registers an app tool, which lets Claude change what the MCP App shows while it's open.

Hana needs `app.registerTool`, the one that runs in the view, despite the other function's name. It requires `@modelcontextprotocol/ext-apps` 1.7.0 or later, and app tools aren't available in every organization or conversation.